**Q: What separates a strong AI disclosure from a weak one?**

Strong AI diligence statements (notes that acknowledge AI's role in your work and commit you to the final output) share three characteristics. They are specific about what the AI was used for. They describe the review that humans carried out. They make clear who is accountable for the final product. You can test your own draft against those three points. If you used Claude on a market analysis, check that a reader can tell which tasks Claude handled, how you or a colleague reviewed its output, and who stands behind the finished analysis.